A platform engineer wants agents to call an internal API without ever holding the real key, and asks whether the sandbox can add it as requests leave.

The ARCHITECTURE.md of Anthropic's openshell-policy reference (`managed-agents/self-hosted-sandboxes/openshell-policy` in anthropics/claude-quickstarts) says NVIDIA OpenShell 0.1.2's supervisor, the component that streams a sandbox's decisions to the gateway, already injects credentials at egress. It lists these mechanisms:

- providers attached to a sandbox;
- endpoints bound to a provider with `credential_binding`;
- placeholders rewritten in headers and query strings, and optionally in bodies and WebSocket messages;
- SigV4 re-signing;
- OAuth token grants, including token exchange with the supervisor's SPIFFE JWT-SVID.

The gateway also withholds static credentials from a supervisor that cannot enforce endpoint bindings. The capability belongs to OpenShell; the openshell-policy reference itself uses none of it.